Hundreds of recorded request and response fixtures back the test suite of a running-coach app that calls the Claude API. Management has decided to reach Claude through the company's Google Cloud project, and the developer fears having to record the fixtures again in a new format.

On Claude Models on Google Cloud (Anthropic managed), the formats carry over. Request bodies, streaming and responses are the Claude API's, as are the `anthropic-version` and `anthropic-beta` headers. Model IDs stay as written: `claude-opus-5-6` and `claude-sonnet-5-6`, with no prefix added and no `@` date separator.

What changes is the URL. Requests go to the host `claude.googleapis.com`, so mocks keyed on the address need updating. In SDK code the endpoint is never written by hand, because the client builds it. Feature availability on this platform has limits, so each feature that the fixtures exercise needs checking.